**A local service swamped by simultaneous calls**

Olu develops against a small test database that accepts only a few connections. When he asks Claude Code to inspect a dozen tables, Claude issues many tool calls in one reply, they run together, and the database rejects some. His workaround has been to ask about one table per message.

`CLAUDE_CODE_MAX_TOOL_USE_CONCURRENCY` fits this problem. It sets the maximum number of tool calls from one of Claude's replies that run at the same time. When the variable is unset there is no cap, which explains the pile-up.

Olu adds a limit of three under the `env` key in `~/.claude/settings.json`, so it takes effect however `claude` is launched:

```json
{
  "env": {
    "CLAUDE_CODE_MAX_TOOL_USE_CONCURRENCY": "3"
  }
}
```

The variable requires Claude Code v2.1.348 or later.